At an insurance firm, the directory groups are named after offices and software licenses, such as "London-3F" and "VPN-users." The identity engineer has been asked to make a finance-only view of Claude usage possible, and no group corresponds to finance.

Smart reports on Claude Enterprise, which analyze how a team uses Claude and what it costs, offer another way to set scope. When identity provider (IdP) groups don't map cleanly to functional teams, the engineer can pass department and cost center from the IdP via SCIM, and reports can be filtered on those values.

With SCIM provisioning in place and department or cost center fields in the user payload, the option to select a specific team or department is available when creating a report. Smart reports are off by default and need to be enabled by an Owner or Primary Owner.